**The webhook signing secret: copy it at first save**

The webhook signing secret lets an AI security server, the service that returns verdicts for Claude Enterprise Inference hooks, verify the signature on each request it receives. The connection test is signed too. Saving the endpoint for the first time generates the secret and reveals it a single time. Copy it and store it securely before clicking **Next**, because it can't be retrieved later. Rotation is the only option afterward.